**Where to see an organization's outstanding setup steps in Claude for Government**

To look at the checklist of steps that remain before members can use Claude, an organization owner in Claude for Government starts in the organization admin portal. The checklist lives under the portal's **Settings** menu, at the entry named **Readiness**. Written as a path, the location is **Settings > Readiness**, and it leads to the organization's Readiness page.